# Local MCP servers and Claude Desktop

The Model Context Protocol (MCP) lets an AI application gain new capabilities from separate programs called MCP servers. A server gives the application secure, controlled access to local resources and tools. Many clients support MCP. Claude Desktop is one of them, and the concepts behind connecting a local server to it apply broadly to other MCP-compatible clients.

A local MCP server is a program running on the user's own computer. It talks to Claude Desktop through the standardized protocol and provides a specific set of capabilities, exposed as tools. Claude uses those tools to perform actions, with the user's approval.

The Filesystem Server is a concrete case. Once it is connected, Claude Desktop has tools to:

- read the contents of files and the structure of directories
- create new files and directories
- move files and rename them
- search for files by name or by content

None of these actions executes until the user has explicitly approved it, which keeps the user in control of what Claude can access and modify.

A second control is the list of directories that the server may access. In Claude Desktop's configuration file, the server's `args` array names the server package and then, in the arguments that follow, the allowed directories:

```json
"args": [
  "-y",
  "@modelcontextprotocol/server-filesystem@2.4.1",
  "/Users/username/Desktop",
  "/Users/username/Downloads"
]
```

These paths can be edited, and more can be added. The list deserves care because the Filesystem Server runs with the permissions of the user's account and can therefore carry out any file operation that the user could perform by hand. A directory belongs in the list only if the user is comfortable with Claude both reading and modifying it.